A community radio station's tool writes on-air announcements from prompts that volunteers tuned over months. Its developer now targets Claude Sonnet 5.6 and wants those prompts brought up to date, but fears a sweeping rewrite that erases the station's voice.

A `/claude-api` command has Claude update the project's prompts for the model, and its second sentence restricts the fixes to behavior the developer confirms:

```text
/claude-api update this project’s prompts for claude-sonnet-5-6. Only fix behavior that I confirm.
```

The same developer also wants to try a separate idea, a small song-request helper, with no existing code or prompts to adapt. Starting fresh has its own command:

```text
/claude-api build a small app that uses claude-sonnet-5-6
```

The first command suits a project that already has prompts, and the second suits a new app on Claude Sonnet 5.6.